**Testing a server behind the corporate single sign-on**

Helen is a platform engineer at an insurance firm. She wants to test an MCP server by signing in once with her company account at the corporate identity provider (IdP), and have that sign-in lead to access to the server.

The MCP Inspector supports this through enterprise-managed authorization, which is turned on for an individual server with `oauth.enterpriseManaged`. The enterprise IdP itself is configured in Client Settings.

With the option on, the Inspector takes three steps:

1. It signs Helen in at the enterprise IdP.
2. It exchanges that sign-in for an ID-JAG, an intermediate credential whose audience is the issuer advertised by the resource authorization server.
3. It redeems the ID-JAG at the resource authorization server, which yields the token for the MCP server.